**Q: I asked Claude Code for an artifact and got an HTML file on disk with no link. What went wrong?**

Artifacts aren't enabled for your session. An artifact should be a live page published to a private URL on claude.ai, so a local HTML file without a link points to that cause, and so does Claude replying that it can't publish. Check the availability requirements, starting with your plan: artifacts are offered on Pro, Max, Ultra, Team, and Enterprise, and further requirements apply. A different symptom is this terminal error:

```text
Artifacts need a claude.ai login
```

That message means you need to sign in.